**Q: My Claude requests use tools but no thinking. Effort is only a reasoning knob, so it does nothing for me, right?**

It still matters. The effort parameter (`output_config.effort` in the Claude Messages API) acts on every token in the response. That covers the text and explanations Claude writes, its tool calls along with their function arguments, and its thinking when thinking is active. Since the reach is all output tokens, effort works whether or not the model thinks. For a tool-using application the effect is direct: at a lower effort level, expect Claude to make fewer tool calls and to keep the ones it makes terser.